**Q: For Claude on Amazon Bedrock via the Python SDK: which versions added messages, `with_options`, and choosing a profile?**

The Bedrock client of the Anthropic Python SDK gained them across three releases in 2024. Version 0.18.0 (2024-03-04) added the Messages API to Bedrock. Version 0.25.0 (2024-04-09) added `copy` and `with_options` to the Bedrock client. Version 0.35.0 (2024-10-04) added a `profile` argument to the client. Code that relies on all three needs 0.35.0 or later. If an older install rejects `profile` while messages and `with_options` work, it is likely somewhere from 0.25.0 through 0.34.0.